**How to troubleshoot the Managed Agents MCP server in Claude Desktop**

These steps apply to the TypeScript MCP server quickstart for Claude Managed Agents (anthropics/claude-quickstarts, `managed-agents/mcp-server-typescript`) when it runs over stdio, where Desktop spawns it as a subprocess.

1. **Confirm that the tools appear.** If Desktop lists no `managed-agents` tools, either the config path is wrong or `bun` is not on PATH for the Desktop process. Use an absolute path to `bun` and read Desktop's MCP logs. On macOS the entry goes in `~/Library/Application Support/Claude/claude_desktop_config.json`:

```json
{
  "mcpServers": {
    "managed-agents": {
      "command": "/absolute/path/to/bun",
      "args": ["run", "/absolute/path/to/managed-agents/mcp-server-typescript/src/server.ts"],
      "env": {
        "ANTHROPIC_API_KEY": "<your key>",
        "CLAUDE_ENVIRONMENT_ID": "<from step 1>"
      }
    }
  }
}
```

   The `<from step 1>` placeholder stands for the ID returned when the environment was created during setup.

2. **Supply the environment.** `CLAUDE_ENVIRONMENT_ID is required` means the `env` block shown above is missing, since stdio servers don't read your shell's environment. Claude Code users should check the `--env-file` path instead.

3. **Watch the session.** `create_session` returns a `session_id` that the frontend Claude has to pass to every later call. When each turn opens a new session, that ID isn't being threaded through, and the quickstart's fix is to tighten the Project instructions.

4. **Inspect empty answers.** `wait_for_idle` is the tool that blocks until the agent finishes. An empty `reply` from it has two possible causes: the agent went idle without emitting text (for example, it made only tool calls), or `status` is not `"idle"`. Call `list_events` to see the full log.